**Planning an upgrade: prompt work and code work**

Upgrading a Claude API application from an earlier generation to a current Claude model touches both wording and requests. Four tasks concern the prompt: describe the wanted behavior exactly, add modifiers asking for quality, request features explicitly, and cut back anti-laziness instructions that demand thoroughness or aggressive tool use. Three concern the request: switch from extended to adaptive thinking on Claude 4.6 and later, stop prefilling the last assistant turn (unsupported starting with Claude 4.6 models and Claude Mythos Preview), and return thinking blocks unchanged in an append-only history. Together these are the seven migration considerations.